A customer success manager gets a good account report from Claude, but the summary runs too long. Her habit is to open a new conversation, paste everything in again, and set a calendar reminder to repeat the exercise every Friday. Unified Claude, the Claude Enterprise experience that brings chat and Cowork together, handles both steps more directly.

She reviews what Claude made and asks for edits in the same conversation, for example by requesting a shorter summary. Once the report looks right, she can ask Claude to run the same task on a schedule, provided her organization has turned on scheduled tasks for her. A scheduled task that uses files or tools on her computer needs that computer on and the Claude desktop app open.

Organizations with zero data retention for Claude Code, the HIPAA-ready configuration, or customer-managed encryption keys don't yet have unified Claude.